A spreadsheet-analysis app uploads customer files, has Claude run code over them, and returns charts. Its developer assumes that because everything starts from one protected workspace, every byte gets the same treatment. The workspace uses Enterprise Frontier Safeguards (EFS), the beta Zero Data Retention offering, and its coverage is narrower than that.

EFS covers requests to the Messages API in a workspace configured for EFS, whichever model is called. Data that Claude Platform features store for their own use falls outside it, even when the feature is used within a Messages API request. Examples are code execution containers, Files API uploads, Batch API results, and Claude Managed Agents sessions.

For this app, the Messages API requests are covered, while files uploaded through the Files API and code execution containers are not. The developer checks each feature's retention rules separately.